**Q: Is there a ceiling on allow and block rules per Bundle in Claude Tag? Our admins add some by hand, and I'd like to know whether those are counted separately from the ones my code creates.**

They share one ceiling. A Claude Tag Bundle takes new domain entries (the allow and block rules for hosts) until it holds 500, and that figure includes entries that people added as well as entries created through the Claude Tag API. If admins have added 120, your code has room for 380 more.

When the Bundle is full, `POST /domains` under the Bundle's URL returns `400` with the error code `domain_limit_exceeded`, so your code can check for that code specifically. The Claude Tag API is in beta and available only to Claude Enterprise organizations.